Whether a patent claim element maps onto an accused product or a prior-art reference can depend on how a disputed term is construed. To make that visible, every flagged term is paired with the readings that support the mapping and the readings that defeat it. While the parties are briefing claim construction, both sides' proposals are charted, and if there is a Markman order, Claude applies it. Anthropic's litigation-legal plugin sets these rules in Step 2 of the patent workflow of its `/claim-chart` skill.